**Refused actions and the 30-second app launch limit in Claude Code on macOS**

An app launch still unfinished after 30 seconds is abandoned, some actions are refused, and some apps get less access than before. All three behaviors date from Claude Code 2.1.329, released November 19, 2026, and apply to macOS. The refusals and the reduced access came from newer safety rules. The feature concerned in every case is computer use.